Opus 4.5 was probably the real breakthrough for Niklas Gustavsson's personal coding, he said in an Office Hours interview with Boris Cherny. The Spotify Chief Architect and VP of Engineering dated the moment to November/December. In his account, the tool went from smart autocomplete to something he could throw real problems at. He did not need much prompt engineering with Opus 4.5: he told it roughly what he wanted, and it did "a pretty damn good job at it."